**Q: Our team works in Git, with the repo synced to Diversion. I assume the Diversion plugin's conversation analysis only covers Diversion commits and leaves Git workspaces out?**

That assumption is mistaken. The Diversion plugin for Claude Code includes ask-analyst-git, the Git-workspace counterpart of ask-analyst. While ask-analyst is meant for requests that require reading the AI conversations captured for Diversion commits, ask-analyst-git is meant for requests that require reading the AI conversations captured for commits in a `.git/` repository.

The condition to note is the sync: ask-analyst-git is intended for a `.git/` repository that is continuously synced to Diversion. The plugin also requires dv, and its session recording is off by default.